**Q: Each entry in our self-hosted Agent Proxy's secrets file is tied to the one connector that was set up for it, right? So another admin can't use my team's secret?**

That isn't how it works. A person allowed to edit credentials saved in your organization's settings can make any secret reference (a credential saved as `secret:<id>`) name any entry in the file. That person can then have the entry's secret sent, for example in a bearer header, to every host in the entry's `allowed_hosts`.

The file also doesn't mark what kind of secret each entry contains. Keep in it only secrets that you'd trust to everyone who can edit credentials, and give each entry the narrowest list of hosts it needs.